To bring up the dispatcher and sandbox pods of self-hosted Claude Managed Agents on GKE, run this from the top directory of the release archive:

```bash
helm install cma kubernetes/chart --namespace cma -f cma-values.yaml --wait
```

The chart must know your registry, the cluster API endpoint to block, and where your servers listen (`egress.cmaServer`). The mode shown lets code in a sandbox send any readable data to the public internet. These values, with your own registry, version and address, live in `cma-values.yaml`:

```yaml
platform: gke
image:
  registry: us-docker.pkg.dev/my-project/cma
egress:
  mode: publicInternet
  clusterCIDRs:
    - 203.0.113.10/32
  cmaServer:
    pods:
      namespace: cma-server
      matchLabels:
        anthropic.com/role: server
    port: 8400
release: 1.2.3
```